**Consolidation and namespacing: two ways to clarify tool choice**

Consolidation and namespacing both reduce ambiguity when Claude selects among tools defined in the Claude API. Consolidation replaces separate tools such as `create_pr`, `review_pr` and `merge_pr` with a single tool that has an `action` parameter. Namespacing puts the service at the front of the tool name, as in `github_list_prs` or `slack_send_message`, and applies when tools span multiple services or resources. Service prefixes become especially important when tool search is in use.